**Decision guide: choosing a model with the scvi-tools skill**

A quick decision tree in the scvi-tools skill, part of Anthropic's bio-research plugin, leads from a question about the data to a model and to the reference file that documents the workflow. It asks six questions.

1. **Is the task to integrate scRNA-seq data?** The answer turns on cell type labels. With labels, choose scANVI and read `references/label_transfer.md`. Without them, choose scVI and read `references/scrna_integration.md`.
2. **Is the data multi-modal?** CITE-seq, which combines RNA and protein, goes to totalVI (`references/citeseq_totalvi.md`). Multiome data, which combines RNA and ATAC, goes to MultiVI (`references/multiome_multivi.md`). When there is scATAC-seq only, the tree names PeakVI (`references/atac_peakvi.md`).
3. **Is the data spatial?** If it needs cell type deconvolution, use DestVI, described in `references/spatial_deconvolution.md`.
4. **Is a pre-trained reference model available?** To map a query dataset onto it, use scArches and follow `references/scarches_mapping.md`.
5. **Is RNA velocity needed?** The model is veloVI, and its file is `references/rna_velocity_velovi.md`.
6. **Are there strong cross-technology batch effects?** The tree recommends sysVI, covered in `references/batch_correction_sysvi.md`.

Two of these branches carry a second condition that should be checked before picking a method. Having spatial data leads to DestVI when deconvolution is the need, and having a pre-trained reference model leads to scArches when a query is to be mapped to that reference.